Socket.io is the library that the Zoom plugin's immersive-mode example uses for multi-participant sync in Zoom Layers API immersive mode, the view that replaces the standard gallery with a custom video layout. In that design the host controls the layout. Whenever the layout changes, the host broadcasts it with Socket.io, and the message reaches all participants by way of the app's own backend. The plugin lives at partner-built/zoom-plugin in anthropics/knowledge-work-plugins.